**Q: My API provider doesn't do server-side fallbacks. Does that mean my Ruby app can't have fallbacks with Claude at all?**

No. Version 1.54.0 of the Anthropic Ruby SDK, released on 2026-07-01, added a client-side fallbacks middleware specifically for API providers that do not support server-side fallbacks.

Fallback support in the Ruby SDK grew in three steps. Version 1.47.0 (2026-06-09) added support for server-side fallbacks on refusal. Version 1.54.0 then added the client-side middleware for providers without that server feature. Version 1.59.0 (2026-07-24) expanded the client-side fallback credit token types and added a server-side fallbacks default option. For your provider, 1.54.0 is the minimum, and 1.59.0 or later includes the expanded token types.